A team that has built 25 document and analysis helpers for Claude cannot attach the whole set to one Messages API call, since the ceiling is 20 per request. Nor can any one helper grow without bound: when uploaded, all of its files, summed at their uncompressed size, are held to 30 MB. These are the request limits for Agent Skills, the folders of instructions, scripts and resources that a request lists in its `container` parameter.